Stop running commands and reach your Anthropic account team immediately if an older CloudFormation stack now lists the bucket you are setting up for Enterprise Frontier Safeguards (in beta). That combination shows that your deploy, made with an edited `RoleDigest`, modified a stack belonging to a different Amazon S3 bucket. The milder case is an older stack listing some other bucket; don't touch it, and simply run the Claude Console dialog's command for your own bucket. "Older" means created before your first deploy for this bucket. The values to compare are **Created time** and `BucketName` on the stack that deployed successfully.